**Q: I'm new to incident response. Will Anthropic's "Cyber at the Frontier, Level 1" workshop give me anything I can use when something actually goes wrong?**

You will leave with a first-hour incident response plan, which is a plan for the first hour of an incident. Participants build it themselves in the last of the workshop's five parts, "Plan your first hour." The plan has clear owners, so it names who is responsible. Anthropic lists this plan among the items that attendees take away from the 90-minute virtual session, alongside a started systems inventory and a started threat model.